**Making Bypass permissions appear in the VS Code mode selector**

Bypass permissions is missing from the mode selector of the Claude Code VS Code extension until you enable it, because the option that adds it is off by default. A firm warning applies: it should be used solely inside a sandbox that cannot reach the internet. In such an environment, search VS Code's settings for `claudeCode.allowDangerouslySkipPermissions` and change it from `false` to `true`.